**Q: Suppose I get my remote MCP server running and wire it into a Claude plugin as a connector. Is that desktop-only, or where will my customers actually be able to use it?**

It isn't limited to desktop. The MCP connector is the part of a Claude plugin that gives Claude access to your product, and once the remote MCP server behind it is live, people can use your product in Claude chat on web, desktop, and mobile. They can also use it in Cowork and in Claude Code. This reach belongs to remote servers specifically: a local MCP server doesn't run in chat, and works only in Claude Code and in Cowork sessions running on the user's computer in the desktop app.